Consider a Go application that uploads a PDF on Monday with a one-day lifetime and sends Claude a message referencing that file on Wednesday. The message fails, since the Claude Files API file has expired by then. It would be a mistake to read that failure as proof of deletion, because expiry (set through `ExpiresInSeconds` in the Go SDK) does not guarantee deletion. The File expiration section at `https://platform.claude.com/docs/en/build-with-claude/files.md` is what to read before depending on expiry for data handling.